Reports, dashboards, tables and data across connected data sources can all be reached by an AI assistant through one connector, according to a listing in the Claude marketplace. That connector is the Zoho Analytics MCP connector, and the listing that makes the claim is titled Zoho Analytics Cloud. The same page says that assistants work with this business data in natural language.